**Q: My agent only refactors files in a repo. Can I drop web search and page fetching without losing the other built-in Claude Managed Agents tools?**

Yes. Leave the toolset enabled in `default_config` and disable the two web tools by name in `configs`. With the Python SDK:

```python
agent = client.beta.agents.create(
    name="Refactoring Agent",
    model="claude-opus-5-6",
    tools=[
        {
            "type": "agent_toolset_20260401",
            "default_config": {"enabled": True, "permission_policy": {"type": "auto"}},
            "configs": [
                {"name": "web_fetch", "enabled": False},
                {"name": "web_search", "enabled": False},
            ],
        },
    ],
)
```

Off is the right setting for your job. Flip `enabled` to `True` on `web_fetch` or `web_search` only when the job as described needs the web. General-purpose and open-ended jobs keep both off. The `auto` policy shown here can pause calls for approval, which your event loop has to answer.